**When a leaked token is not the whole problem**

Two failed attempts to revoke a leaked MCP tunnel token move a Claude Enterprise incident into the compromise response, where the tunnel is shut down and replaced. The same holds if a certificate authority (CA) or token on the tunnel remains unaccounted for after every install's CA fingerprint has been checked. A suspected intruder qualifies too, whether in an Owner's account or session or in a cluster or host where the tunnel stack runs. The procedure for responding to a leaked token is for incidents that match none of the compromise cases.